# How to fully disconnect SSO from a Claude or Claude Console organization

This procedure removes the single sign-on (SSO) connection between your Identity Provider and a Claude Team plan, Enterprise plan or Claude Console organization. The deletion is permanent, so confirm that you want it before you begin.

## Steps

1. Open your settings. Team and Enterprise plans use **Organization and access** at claude.ai/admin-settings/organization. Claude Console uses **Identity and access** at platform.claude.com/settings/identity.
2. Check **Require SSO for Claude** and **Require SSO for Console**, the toggles that force users to log in through SSO. Turn off each one that is on.
3. In the **Authentication** section, click "Manage SSO."
4. Under **Danger zone**, select "Delete connection."
5. Type the confirmation text exactly:

```
DELETE CONNECTION
```

## Why the toggles come first

While SSO is required, "Continue with SSO" is the option users must take. Deleting the connection with a requirement still on can leave people blocked from signing in until the change takes effect. Check both toggles, not just the one for the product you happen to have open.

## What users experience afterward

A verified domain is a company email domain that your organization has proved it owns. Once the connection is deleted, every person with an email address on any of your verified domains is signed out. To return, each of them signs in with an email login link. If you have verified several domains, the sign-out covers all of them, so tell those users in advance to expect it.

There is no undo for the deletion after you confirm it.